**Billing for `claude/diff` and `claude/code_review` in Claude Approvals**

`claude/diff` and `claude/code_review` are the two classifiers that come with Claude Approvals, in public beta for Team and Enterprise organizations. `claude/diff` is billed for each answer that calls a model. `claude/code_review` is billed as Code Review. The general rule for classifiers is that a run that calls a model is billed by tokens to your organization's usage credits.